**Constituent profiles in the Blackbaud connector**

Constituent profiles are detailed donor records that the Blackbaud connector makes available to Claude from Raiser's Edge NXT. They include contact information, affiliations and giving history. A user retrieves one with a request such as "Show me the profile for Jane Smith, including her contact information and recent donations." This kind of donor lookup suits preparing for donor meetings, reviewing relationships and verifying contact details.